An organization that doesn't want new Cowork tasks to begin in "Automatically approve" mode by default turns off the setting called "Start new tasks in 'Automatically approve' mode". Leaving it unset or switching it on means Anthropic's default is what applies. The Claude Compliance API logs changes to this setting. In the output of `GET /v1/compliance/activities`, look for a `ClaudeOrganizationSettingsUpdated` activity whose `updates` contain the type `cowork_auto_mode_by_default_enabled`.